A developer is writing internal documentation for analysts who use a biopharma data plugin with Claude. She wants an exact inventory of the tools it exposes, spelled correctly, so that the guide matches what the connector offers.

The Maven Bio listing in the Claude marketplace names 16 tools for its connector:

```
aggregate_records
fetch_related
get_artifact
get_deals
get_financials
get_financings
get_monitors
get_recent_events
list_artifacts
match_entity
read_document
research_bio_evidence
research_entity
research_landscape
search_documents
search_entities
```

Six names begin with `get_`, three with `research_` and two with `search_`. The remaining five are `aggregate_records`, `fetch_related`, `list_artifacts`, `match_entity` and `read_document`. She should take care with `get_financials` and `get_financings`, which are two separate tools with similar spellings.